A developer at a podcast-hosting company logs how large each episode transcript is before Claude summarizes it. He already calls the Claude API to measure the text, but his log column needs a single number and he is writing the whole response object into it.

The response from the `count_tokens` endpoint (`POST /v1/messages/count_tokens`) carries the count in a field named `input_tokens`. With the Anthropic Python SDK, it is an attribute on the returned object, read as `resp.input_tokens`:

```python
from anthropic import Anthropic

client = Anthropic()
resp = client.messages.count_tokens(
    model="claude-opus-5-6",
    messages=[{"role": "user", "content": open("episode.txt").read()}],
)
print(resp.input_tokens)
```

That value is what belongs in the log. It reflects `claude-opus-5-6`, the model named in the request, so the summarizer should be running on the same model ID.